**Where to fix a typo in something Claude made**

The night before a parents' meeting, a school counselor spots a wrong date on slide four of a deck she made with Claude Slides. She wants to change it herself and needs to know where to do that.

The deck is an artifact, the kind of content that opens in a panel beside a Claude conversation. To edit an artifact, she uses Claude on the web or Claude Desktop. Either one works, so she can open Claude in her laptop's browser or launch the desktop app, open the deck, and correct the date.

The same two places apply to artifacts made with Claude Docs and Claude Design. All three tools are available on Free, Pro, Max, Ultra, Team, and Enterprise plans, and on Enterprise they turn on by default on October 15, 2026.